Thirty minutes per document, compared with roughly two hours before, is the end-to-end figure Anthropic reports for one of its legal team's Claude workflows. At a lawyer's request, Claude reads earlier assessments, applies the standard concerns captured in the team's Skill, and produces a new draft, which the lawyer goes on to review and finalize. The documents in question are privacy impact assessments (PIAs).